`getOffers`, `getOfferDetail` and `downloadPricebook` form the Product Catalog tag of the Zoom Commerce API, as listed in the Zoom plugin's Commerce reference (anthropics/knowledge-work-plugins).

```
POST /commerce/catalog
GET /commerce/catalog/{offerId}
GET /commerce/pricebooks
```

`getOffers` gets the Zoom Product Catalog for a Zoom Partner, and it uses POST even though it retrieves data. `getOfferDetail` gets the details of a Zoom product or offer. `downloadPricebook` gets the pricebook in a downloadable file.